Having everyone on a marketing team work from the same playbook depends, in one Claude marketplace listing's description, on keeping three things together: the team's context, its processes and its goals. The listing says these sit in one place when the team has an account with Kowalah, the name of the plugin aimed at marketing team leaders.